Six interns at a podcast network are building a dashboard that shows which add-ons Claude loads in each show's Slack channel. To save time, their mentor considers sharing the admin key that the release job already uses.

That Enterprise Admin API key carries the `write:claude_tag` scope, and it should stay with few people. In the Claude Tag API, a beta for Claude Enterprise organizations only, this scope by itself lets the holder add a plugin to a Claude Tag Bundle, which gives Claude tools in the Slack channels and workspaces it's attached to. An added plugin's hooks and MCP servers run in the sessions that use the Bundle, so sharing the key would let each intern add code to Claude's sessions.

The dashboard only displays lists. Reading a Bundle's plugins calls for `read:claude_tag`, so the mentor can give the interns a key with that scope and without `write:claude_tag`.